A backend developer at a media company is wrapping a remove-from-group call in an internal admin tool, and a reviewer asks whether the request must carry a version header. The call is Remove RBAC Group Member in the Claude API, part of the RBAC Groups API that only Claude Enterprise organizations have.

For this endpoint, `anthropic-version` is an optional header whose value is a string. When the developer includes it, a request with the value `2026-10-21` looks like this:

```bash
curl https://api.anthropic.com/v1/organizations/rbac_groups/$RBAC_GROUP_ID/members/$USER_ID \
    -X DELETE \
    -H 'anthropic-version: 2026-10-21' \
    -H "Authorization: Bearer $ANTHROPIC_API_KEY"
```

The request removes the User from the RBAC Group, except where the group was provisioned by an identity provider (source type `"scim"`); membership of those groups cannot be modified via the API.